To build a quarterly report on Claude plugin adoption, a business analyst at a publisher loops over ninety days, makes one call per day, and merges the results in a spreadsheet.

A single range query replaces the loop. On the Claude API endpoint `GET /v1/organizations/analytics/plugins`, the `starting_date` parameter turns on range-rollup mode, which works like that of the `/skills` analytics endpoint and returns one row per entity aggregated over the whole range. `starting_date` is inclusive, is a UTC date in YYYY-MM-DD format, and can be no earlier than 2026-01-01.

```
GET /v1/organizations/analytics/plugins?starting_date=2026-01-01&ending_date=2026-04-01
```

Because `ending_date` is exclusive, this covers January through March. He must drop his old `date` parameter, since a request uses either `date` or `starting_date`, not both. The API key needs the `read:analytics` scope.